**When a Claude feature is marked "unconfirmed" for a cloud platform, that's a polite way of saying no, isn't it?**

It isn't. A Claude feature on a given provider platform has one of four statuses:

- **GA** (shown as Yes): generally available.
- **beta**: available as a beta.
- **No**: not supported on that platform.
- **unconfirmed**: not verified either way.

"Unconfirmed" and "not supported" are separate values. Web fetch on Amazon Bedrock is a real No. Token counting for Claude Fable 5.2 and Claude Mythos 5.2 on Amazon Bedrock is unconfirmed: it might work or might not, and neither outcome was verified. Context editing is an example of beta, with that status on Bedrock, Vertex AI and Microsoft Foundry.